Showing inflows in a TRES Finance ledger link takes `balanceFactor=1`, and outflows take `balanceFactor=-1`; typically just one of the two is given. Transactions lacking a counter transfer are selected with `missingCounterMatchedTransfers=true`, those having one with `false`, and `all` is the default. The view defaults to `readyPending` and can be switched through `transactionView` to `onlyReady`, `onlyPending` or `onlyDeleted`. Any of `isManual` and `onlyPlug` may go into `transactionType`.

```
?missingCounterMatchedTransfers=true&transactionView=onlyReady
```

These values are listed in tres-ledger-link, a skill of the TRES Finance plugin for Claude Code.